Claude Opus 5.6 (`claude-opus-5-6`) supports fast mode, the higher-throughput inference setting, on Google Cloud only. On Claude Models on Google Cloud (Anthropic managed), it is available through the Messages API and Managed Agents. On Claude Models on Google Cloud (Google managed), it is available through the Messages API. Neither the Claude API nor Microsoft Foundry, whether hosted on Azure or on Anthropic, lists fast mode for Claude Opus 5.6.